**The shared wrapper that adds a field nobody asked for**

A radio station's developer adds Claude Sonnet 5 to a tool that drafts presenter links between songs. Her own code sends only a prompt, yet every call returns a 400 error. The culprit is the station's in-house helper library, which silently attaches `top_p` to every outgoing model request.

Claude Sonnet 5 (`claude-sonnet-5`) returns a 400 error when a request sets any one of three parameters: `temperature`, `top_p`, or `top_k`. One is enough to fail the call, so swapping `top_p` for `temperature` or `top_k` does not help.

The fix belongs in the helper: when the target model is Claude Sonnet 5, it must leave all three fields out of the request. She should check the final payload as well as her calling code, since defaults injected by a lower layer count as setting the parameter.